`workflow_run.status_idle` signals that a dynamic workflow run in a Claude Managed Agents session has been paused by the session's budget. Its counterpart, `workflow_run.status_running`, follows when that run resumes. The pair is issued per run: every run that the budget pauses gets the idle event and later the running event. Resumption comes from raising the budget above the consumed list cost or removing it, not from any event the client sends.